A community forum generates alt text for whatever members post: camera photos, screenshots, stickers and looping reaction clips. The developer needs to decide which uploads can go straight to Claude and wonders why captions for the looping clips never mention the motion.

Claude supports four image formats, each with its own media type:

- JPEG: `image/jpeg`
- PNG: `image/png`
- GIF: `image/gif`
- WebP: `image/webp`

For a base64 image on the Claude API, that value goes in the `media_type` field of the `image` block's `source`. Uploads in any other format need converting to one of the four.

Animations are unsupported, and only the first frame is used, which explains the captions that ignore movement. To cover later moments of a clip, the forum can extract frames itself and send them as separate still images in one request, since Claude analyzes multiple images jointly.